The maker of a beekeeping app left the summary of her hive-inspection instructions blank for now, and she wrapped the title in `<title>` tags out of habit. She wants Claude to use the file as an Agent Skill.

Both choices break the validation rules. A Skill's main file, `SKILL.md`, requires YAML frontmatter, a metadata block with two mandatory fields:

- `name`: at most 64 characters
- `description`: at most 1,024 characters, and it cannot be empty

XML tags are not allowed in either field. The `name` is further limited to lowercase letters, numbers and hyphens, with no reserved words.

```yaml
---
name: hive-inspection
description: Turns beekeeper field notes into hive inspection records. Use when the user mentions hive checks, brood, queens or mite counts.
---
```

These two fields are the metadata that gets pre-loaded at startup, while Claude reads the rest of `SKILL.md` only when the Skill becomes relevant.